# Troubleshooting blocked commands and failed turns: Claude Desktop on Bedrock Mantle

These entries cover Claude Desktop on 3P (third-party inference) with Amazon Bedrock Mantle. "Manual mode review" means the provider's review of shell commands and sub-agents, which Claude tab sessions in **Manual** mode request in version 19.39161.1 or later. The main conversation on the Claude 3 models, Claude Opus 4 and 4.1, and Claude Sonnet 4 and 4.5 doesn't request it.

**A command didn't run in Manual mode, and the user saw no approval prompt.**
The provider's review may have flagged it. A flagged command is not executed, and Claude doesn't ask the user about it.

**Claude refused a command that got no verdict.**
Without a verdict, `builtinToolPolicy` decides, and by default the command runs. Claude can still refuse when the request's content prevented the review, for instance because the request was too long. Setting `Bash` to `"ask"` in that policy makes Claude ask the user first.

**Turns in the Claude tab fail behind the organization's own proxy.**
The proxy may be refusing requests that ask for the review. Configure it to pass each request through unchanged.

**Auto mode turns fail after February 16, 2027.**
Claude Code's built-in safety check ends that day at 10 AM Pacific Time (18:00 UTC), and versions earlier than 19.9903.1 can fail afterward. Bring every device to Claude Desktop 19.9903.1 or later, ideally ahead of the date. If you install Claude Code on SSH hosts yourself, those hosts come first.

**Auto mode pauses for approval or skips actions after that date.**
This is what happens to an action that needs a review and doesn't get one from the provider. Sessions that do receive the review behave as before.